# Why does my plugin dashboard show stale access settings?

**Question.** Our C# dashboard lists the organization-owned plugins in our Claude Enterprise organization through the Plugins API. It caches each plugin's installation settings (who can use it) and refreshes them when the plugin's `updated_at` moves. A colleague changed a setting, and the dashboard never noticed. I also want a "changed by" column.

**Answer.** The cache key is the problem. Changing an installation setting leaves the plugin's `updated_at` alone, so that timestamp cannot signal access changes. Reread the settings from `GET /v1/organizations/plugins/{plugin_id}/installation_settings`, which accepts the `read:plugins` scope. It returns each group's setting and the plugin's own organization-wide setting, ordered by `created_at` descending.

The "changed by" value is not on the setting, which stores no actor. Setting changes are recorded on the Activity Feed, and the `plugin_installation_preference_updated` event is where the actor appears.

Mind the casing while mapping fields. The C# and Go SDKs expose `installation_preference` as `InstallationPreference`, and `organization_installation_preference_inherited` as `OrganizationInstallationPreferenceInherited`. A Java or PHP version of the dashboard would read `installationPreference` and `organizationInstallationPreferenceInherited`.

The inherited flag deserves a column too. Two plugins can show the same organization-wide value and still behave differently later. One inherits its marketplace's default, has no organization-wide entry in the list, and follows changes to that default. The other had its `organization` target written, which sets the flag to `false` even when the value matched the default, and it ignores later default changes until that organization-wide setting is removed.